`docker compose up -d`, run from the Compose file's directory, is the last step when first setting up agent identity (signed tokens that name each agent) in the Docker Compose stack of self-hosted Claude Managed Agents. It takes the place of a restart. Two cases use the regular procedure for applying a settings file change instead: Kubernetes deployments, and changes to the settings or key files alone.